Ten cents per million tokens is what Claude Haiku 4.5 charges for a cache read under prompt caching. Requests to this model sent through the Batch API get half off, on input and output alike, from base prices of $1 and $5 per million tokens. The $0.10 rate should not be carried over to another model, since cache read prices vary from one Claude model to the next. Each model's rates and discounts appear in the full price list, the Pricing page at https://platform.claude.com/docs/en/about-claude/pricing.